**My Agent Skill has grown to include a couple of helper scripts and reference files next to `SKILL.md`. Is it still easy to put under source control?**

It is, since the unit is the directory and not the single file. An Agent Skill directory holds `SKILL.md` together with any bundled files, so it maps naturally to one Git-tracked folder, with your scripts and reference files inside it. Storing the folder in Git gives you three things. You get history tracking, so past changes are on record. You get code review through pull requests, so a colleague sees edits before they merge. You also get rollback capability, so an earlier state of the Skill can be restored.